The Revolut X plugin for Claude is limited to looking up and reading data. Its Claude marketplace listing states the limit directly: "It does not place, replace, or cancel orders." The tool names match that scope, since each listed tool begins with the prefix `revx_get_`, as in `revx_get_balances`, `revx_get_order` and `revx_get_tickers`.